Identity management permission is what a Claude Enterprise administrator needs to change which roles are excluded from Inference hooks, the feature that sends requests to the organization's AI security server for a verdict. Each edit to the exclusion list is logged in the organization's Activity Feed as a role permission change, either `rbac_role_permission_added` or `rbac_role_permission_removed`. The Activity Feed also records changes to the **Inspect** setting and to the roles chosen for inspection.